**The `user.interrupt` event in Managed Agents**

`user.interrupt` is a Managed Agents session event (beta, Claude API) that pauses agent execution and returns control to the user. Its reach depends on the optional `session_thread_id` field. With the field present, only the named thread is interrupted. With the field absent, every non-archived thread in a multiagent session is interrupted, or the primary thread alone in a single-agent session. The event also has an `id` and an optional `processed_at` timestamp.